**Glossary of build and version terms for Claude in Rust**

These terms come up when you add the Anthropic Rust SDK, published as the `anthropic` crate, to a project that calls the Claude API.

**Cargo feature.** A named switch that adds an optional part of a crate to your build. The SDK keeps several things behind such switches, including the Admin API, the cloud platform clients, OpenTelemetry spans and the mock client. One command pattern turns any of them on:

```bash
cargo add anthropic --features <feature>
```

**`admin`.** The feature that brings in the Admin API. A Rust program that needs to call that API runs `cargo add anthropic --features admin`.

**`schemars`.** The feature that derives JSON schemas from types defined in your own code, for use with structured outputs. Its command is `cargo add anthropic --features schemars`.

**rustls.** The TLS library that the SDK uses when you haven't chosen another one.

**`native-tls`.** The feature that replaces rustls with the TLS library of the system.

**SemVer.** Short for semantic versioning, the scheme that gives version numbers their meaning. The `anthropic` crate follows SemVer as Cargo defines it.

**Beta.** The current status of the Rust SDK. Until the crate reaches version 1.0, a minor release can include breaking changes, so a step to a new minor version may require edits to your code.